**Choosing how a PR field is compared**

An exact value calls for equals, a substring for contains, and a prefix for starts with. Including or excluding a set of values uses is one of or is not one of, and a pattern uses matches regex. Each of these six operators is paired with a field, like Author or Labels, to form a pull request filter on the GitHub trigger of a Claude Code cloud scheduled task, the research preview feature that used to be called a routine.